# Questions about rolling Claude Tag out to members

Claude Tag brings Claude into Slack channels for organizations on Team and Enterprise plans. These answers cover how people hear about it and how Claude gets into their channels.

**Will everyone get a message when we launch?**
By default, yes. The launch step has a toggle named **Let members know they can now tag Claude**, and it is on unless you change it. After launch, Claude sends a direct message (DM) to each member of the workspace to help them get started.

**Do those messages cost us anything in usage?**
They don't count toward your usage.

**Can we launch quietly and announce later?**
Turn the toggle off before launching to skip the DMs. When you're ready, open the Claude Tag admin page at `claude.ai/admin-settings/claude-tag`, find the row **Let people know they can talk to Claude**, select **Notify members now**, and confirm.

**How can we tell whether the DMs were sent?**
That same row reads **Members notified** once they have gone out.

**Why do we see neither the toggle nor the row?**
Pairing a whole Slack Enterprise Grid removes both. In that case the launch step hides the toggle, launching sends no DMs, and the admin page has no row for sending them.

**A team wants Claude in its own channel after launch. What does it do?**
Run this in the channel:

```text
/invite @Claude
```

The command works for private channels and for any additional channels you want Claude to join later.